**My API key belongs to a team workspace, not the Default one. Is the Claude Managed Agents trace URL with `default` in it still right for my sessions?**

No, that segment has to change. A session's trace is at this address, shown here as a Ruby script would print it:

```ruby
puts "Trace: https://platform.claude.com/workspaces/default/agents/sessions/#{session.id}"
```

The word `default` after `/workspaces/` applies only when the API key is in the Default workspace. For a key in any other workspace, replace it with that workspace's ID. The rest of the URL stays as it is, and the final segment is the ID of the session returned by `client.beta.sessions.create`.